To give a Claude Managed Agents agent the prebuilt tools without web search or URL fetching, name both web tools and disable them. Omitting them has the opposite effect, because the toolset type written alone, `{type: agent_toolset_20260401}`, turns on all eight tools. The setting that disables the pair is the `configs` field on the toolset:

```yaml
configs: [{name: web_fetch, enabled: false}, {name: web_search, enabled: false}]
```